A restaurant owner looks at a summary of what she owes suppliers and sees a negative number, which cannot describe the bills leaving her account next month. The cash-flow-snapshot skill in Anthropic's small-business plugin explains this for QuickBooks: the accounts payable (AP) aging summary nets vendor credits and goes negative, so it is never used as the source. Claude reads AP in two calls instead. The balance sheet's A/P line gives the total. For the timing of what leaves, it calls `qbo_accounting_get_ap_aging_detail` with `due_before` set to the forecast horizon, with rows bucketed by due date and credits kept apart. The `due_before` limit matters because an unconstrained detail call overflows, a problem the skill labels Trap 1. QuickBooks also supplies receivables (AR) aging, recurring costs and the balance sheet.